Unified Claude, the Claude Enterprise experience that brings chat and Cowork together, requires no installation by employees. Each group has a start date for access. A user who doesn't see the new experience on that date should refresh the Claude app.